**I resumed a conversation and it looks behind. Where did the newer part go?**

*Earlier that conversation had moved to the background in Claude Code. Now when I resume it, I can't tell whether I'm looking at the latest version or a stale one.*

You may have opened the old copy. A conversation that moved to the background can have a newer copy than the one you resumed, and Claude Code 2.1.359 (January 5, 2027) improved this case. With that release, the old copy began saying that the conversation had moved to the background, and it showed the command that opens the newer one. Run the command it displays to get to the current copy.